**Q: Building a dashboard for lost reasoning on the Claude API. We route some chats between models. Can I sum all the binding mismatch entries into one number?**

Keep two counters, because two checks share the response on models with preserved thinking, such as Claude Fable 5.1. `prefix_binding_mismatch` means your harness edited something before a `thinking` block, and it is the only metric for such edits. `model_binding_mismatch` appears when a conversation moves to a model that cannot read an earlier block. Those entries are expected and unbilled, have not produced a 400 in any test to date, and don't indicate a harness bug. They do represent reasoning that was lost, so report them, but separately from the prefix breaks that you are trying to bring to zero.